**Q: compliance-scan vs. compliance-lookup in Claude for Financial Advisors: what's the difference?**

One examines content and the other checks a fact in a system. `compliance-scan` scans a single piece of client-facing content against the Marketing Rule's seven general prohibitions and against specific content rules, such as those on performance, testimonials, third-party ratings and promissory language. `compliance-lookup` checks one thing against one connected system on behalf of the `compliance` skill, the skill that writes or reviews client-facing material. An example of such a check is who a testimonial's author is to the firm, covering client status, relationships and conflicts. Both helpers are included in the Claude for Financial Advisors plugin.